**Q: How do I point `AnthropicGoogleCloud` at my own URL? And does that cover all endpoints or only Messages?**

Set the `base_url` argument, or its environment variable `ANTHROPIC_GOOGLE_CLOUD_BASE_URL`. `AnthropicGoogleCloud`, the Anthropic Python SDK client for Claude Models on Google Cloud (Anthropic managed), normally derives a gateway URL by itself, and `base_url` overrides that derived URL for every route. Messages, Models, Batches, Files, Admin and beta requests all go to the address you give.

Be careful with the variable name. This client never reads `ANTHROPIC_BASE_URL`, so setting that one changes nothing. An override also relaxes the other settings: `project`, `location` and `workspace_id` are required only when the URL is derived.